`claude-haiku-5-5` (Claude Haiku 5.5) is the default model choice for the cheaper worker agent in a Claude Managed Agents (beta) roster, the list of agents a coordinator may delegate to. Claude Sonnet 5.6 replaces it when the worker needs more judgment. Either way, the worker gets a narrow `system` prompt and only the tools its job requires, as in this Python SDK example:

```python
worker = client.beta.agents.create(
    name="Web researcher",
    model="claude-haiku-5-5",
    system="Answer exactly the question you are given. Search and read as much as you need, then report concise findings with a source URL or file path for every claim.",
    tools=[{
        "type": "agent_toolset_20260401",
        "default_config": {"enabled": False, "permission_policy": {"type": "auto"}},
        "configs": [{"name": n, "enabled": True} for n in ("read", "glob", "grep", "web_fetch", "web_search")],
    }],
)
```